Your choice of SDK language decides whether you can check what a tool returned before it goes back to Claude, when the Claude API's beta tool runner drives the tool-use loop. Four runners (C#, Go, Java and PHP) currently give you no hook for that moment. Rust developers have no runner to begin with and write the manual loop themselves. Three languages do allow the check. A Ruby program finds the results in the final element of `runner.params[:messages]`, a TypeScript program calls `runner.generateToolResponse()`, and a Python program calls `runner.generate_tool_call_response()`.